Ten minutes before a renewal call, an account manager named Priya needs to remember what the customer objected to last quarter, and she has no time to replay old meetings. The Claap plugin, listed in the Claude marketplace, is built for questions like hers. It brings a company's sales context into Claude, so that she can ask about any deal, call or objection in plain language. According to Claap's listing, the reply is a sourced answer that arrives in seconds. The listing sums up the plugin as "Your sales context, inside Claude." To set it up, Priya would use the "Add to Claude" button on the Claap page of the Claude marketplace; the plugin then works with the Claap workspace her team already has.